`poll` and `run` are the two `ant beta:worker` subcommands for self-hosted Claude Managed Agents environments, whose tools execute on your infrastructure. `ant beta:worker poll` with `--on-work <script>` runs your script for each work item, for example to spin up a fresh container per session. The other command is the entrypoint inside such a container:

```sh
ant beta:worker run --workdir <dir>
```

One exception applies. If the session needs memory stores, the container's entrypoint is the SDK worker in place of this command.